**Q: How can I tell from Terraform which agent version a Managed Agents deployment runs, and where its sessions run?**

Read the entry for that deployment in the `items` list of the `anthropic_beta_deployments` data source, from the Anthropic Terraform provider. Its `agent` attribute references the agent that the deployment runs, resolved to a concrete version. It has two fields: `id`, a String, and `version`, a Number. A separate attribute, `environment_id`, is the ID of the environment where the deployment's sessions run.

```hcl
data "anthropic_beta_deployments" "all" {}

output "first_agent_version" {
  value = data.anthropic_beta_deployments.all.items[0].agent.version
}
```

This output assumes the list holds at least one deployment. All of these attributes are read-only.